A logistics company sketches its agents like an org chart. A director agent calls regional manager agents, and each manager calls its own warehouse agents. The developer plans to give every manager a helper list of its own.

Claude Managed Agents multiagent sessions (beta) allow only one level of delegation. The coordinator declares a roster, the agents it may spawn, in its top-level `multiagent` field of type `multiagent_20261001`. A roster member must not have its own `multiagent` configuration.

The design has to be flat. The director becomes the coordinator and lists both the regional and warehouse agents in `subagents.predefined_agents`, each created without `multiagent`. To pass work between specialists, the coordinator puts input and output paths in each task, since all agents share the container's filesystem. A warehouse agent writes its file, and the coordinator hands that path to a regional agent.